An online music school hired Hana to fix the video lessons on its website. The previous developer left little documentation, and some of the interface code seems to assume an ordinary Zoom meeting. She needs to know where to begin.

The first check in the Zoom plugin's Video SDK Web preflight runbook, part of a Claude plugin for Zoom integrations, is to confirm the integration surface. Hana should verify that the app is a Zoom Video SDK custom session flow for Web and not the Meeting SDK. She should then verify that the UI and state are driven by session events rather than meeting semantics.

One more condition applies if the app runs on a wrapper platform: the runbook says such platforms require JS/native bridge synchronization checks.